To get debug logs from Claude Code, either start it with the `--debug` flag or use the matching environment variable, `DEBUG`. Four values activate it: `1`, `true`, `yes`, and `on`. Other tools sometimes use the same name with patterns such as `DEBUG=express:*`, and those leave Claude Code's debug mode off. Output lands in `~/.claude/debug/<session-id>.txt` unless `CLAUDE_CODE_DEBUG_LOGS_DIR` sets a different path.

```bash
claude --debug
```